Authentication for SDK access is step three of six in the Android Lifecycle Workflow that the partner-built Zoom plugin for Claude gives for the Zoom Meeting SDK. It follows SDK initialization, which is step two, and precedes the request to join or start a meeting, which is step four. The workflow lists the ways to carry it out as "non-login/API user paths or signed flow." The plugin is part of Anthropic's knowledge-work-plugins repository.